# Troubleshooting: features missing in a HIPAA-ready Claude Enterprise organization

Several missing features trace back to the HIPAA configuration, the Claude Enterprise organization setting that puts Claude Code (local mode) and Cowork (local mode) under the organization's Business Associate Agreement (BAA) with Anthropic.

**Members can't use Cowork in Claude Desktop.** With the configuration applied, this feature is off until an Owner turns it on in Organization settings > Cowork. The BAA covers it.

**Cowork in the cloud or Dispatch can't be used.** This is expected. Neither Cowork in the cloud nor Dispatch, the Cowork agent that runs tasks in the background, is available once the HIPAA configuration is applied to Claude Code (local mode) and Cowork (local mode). Without the configuration both are available to use, but the BAA doesn't cover them.

**Claude Design, Claude Slides or Claude Docs can't be used.** All three are in beta and are not yet available for HIPAA-ready organizations.

**A feature works, but nobody knows whether it can handle protected health information (PHI).** Look up its coverage value in Anthropic's BAA tables for Claude Code and Cowork. "Covered" means the BAA covers the feature and members can process PHI with it. "Not covered" describes a feature that members can use, either right away or after an Owner turns it on, and PHI has to stay out of it. "Not available" marks a feature that is unavailable while the configuration is applied, so coverage isn't a question for it.